**`thread_not_found` as the only sign that late results are unsupported**

The 404 error with code `thread_not_found` has a specific role for async tools on message threads, the Claude Messages API beta (`message-threads-2026-08-12`) that keeps a conversation on the server. Some threads don't accept late results at all, a late result being an async call's result sent in a later request. This error on the continue request is the only thing that tells you so, and it doesn't state its cause.